**Q: Is `work.id` the session ID? I'm mapping poller output to container env vars for self-hosted Managed Agents and keep second-guessing myself.**

`work.id` is the work item's ID. The session ID sits at `work.data.id`. An orchestrator that launches one container per session injects five variables:

```python
env = {
    "ANTHROPIC_SESSION_ID": work.data.id,
    "ANTHROPIC_WORK_ID": work.id,
    "ANTHROPIC_ENVIRONMENT_ID": work.environment_id,
    "ANTHROPIC_BASE_URL": os.environ["ANTHROPIC_BASE_URL"],  # pass through
    "ANTHROPIC_WORK_SECRET": work.secret,
}
```

In this Python example, `work` is an item yielded by `client.beta.environments.work.poller(...)`. Four values come from the item, and `ANTHROPIC_BASE_URL` is passed through from the orchestrator. `work.secret` is a per-session credential: give it only to the sandbox serving that session and never log it, which rules out printing this dict. `ANTHROPIC_ENVIRONMENT_KEY` does not belong in it.